**Q: Our admin controls plugins and Corporate Legal hasn't shown up for us yet. I assume that means I can't run data room diligence in Claude Cowork until it's approved?**

You can start now, because the plugin is optional. When an admin manages plugins and Corporate Legal isn't available yet, skip it and give Claude Cowork a plain diligence prompt: read the connected data room, categorize the documents, extract key provisions from the material contracts, flag the issues, and cite each entry. That works without the plugin.

What the plugin adds is a starting point. Its M&A skills, such as `/diligence-issue-extraction` and `/tabular-review`, come already structured to walk a data room, pull the provisions that matter on a change of control, and cite every finding back to its source document.